**Q: I merged an imported project into an existing one in Claude Desktop on 3P, then noticed files were missing because my export predated version 6.28899.2. A fresh export and import will fill the gaps, right?**

No. Once a project has been merged into another project, a later import doesn't bring its files. You move them by hand instead: copy the project's folder from the old device to the new one, then add the copied folder to the project that you merged it into.

Take care when you paste. If the new device already has a folder with the same name, don't let the copy replace it. On the old device, the project's folder is by default in the **Projects** folder under the app's storage path.